**Can I remove a Claude Code plugin marketplace from just the project settings and keep it in my user settings?**

Yes. Add `--scope` with `user`, `project` or `local`, each of which names one settings file:

```bash
claude plugin marketplace remove your-marketplace --scope project
```

Leave the flag off and Claude Code strips the declaration from all scopes at once. The marketplace has to be declared in the scope you name. Otherwise the command fails with a message like `Marketplace 'your-marketplace' is not declared in project settings. Omit --scope to remove it from all scopes.` If the scope you pick happens to be the last one declaring the marketplace, Claude Code also uninstalls its plugins.